In a pull request for a travel-itinerary builder, the author adds a beta header to the shared HTTP wrapper so that every Claude API call carries it. Only the requests made for travel agencies that pay for their own usage are new, and the reviewer asks whether the internal calls need the header too.

They don't. Linked billing, the feature that lets customers pay for Claude usage through their own Claude organization, is in beta on the Claude API under this beta header value:

```
user-profiles-billing-2026-10-01
```

The header is required only on requests that send `billing_policy`. A call that leaves `billing_policy` out works without it, so the author can attach the header in the code path that sets `billing_policy` and leave the shared wrapper alone.